**Time savings from ChatAndBuild plus Claude?**

Anthropic's case study reports a 90% reduction in app development time. The figure applies to ChatAndBuild users who are building AI-powered platforms, which is the group the case study attaches it to. ChatAndBuild is an AI-powered no-code app development platform on which people create applications from natural-language descriptions, with Claude handling the code generation. The 90% number is the result stated in the customer story, listed among the outcomes ChatAndBuild achieved with Claude.